`openTelemetry: false` is a constructor setting on `Anthropic\Client` in the Anthropic PHP SDK. It turns OpenTelemetry spans off for the one client built with it. The same `openTelemetry` argument accepts an array when you want to configure tracing of Claude API calls, and the boolean `false` when you want no spans from that client.

```php
use Anthropic\Client;

$quietClient = new Client(openTelemetry: false);
```